**ActVox commands and actvox-worker compared: what each one changes**

The ActVox plugin for Claude comes with four skills (actvox, actvox-document, actvox-html-page and actvox-team-setup), three slash commands and actvox-worker. The commands and the worker differ in whether they alter the ActVox workspace and in what the user has to do first. The table follows their descriptions in the Claude marketplace listing.

| Part | Purpose | Effect on the workspace |
|---|---|---|
| /actvox-status | Checks the ActVox connection and shows what the workspace holds | Changes no pages, tasks or comments |
| /actvox-inbox | Lists the tasks and @mentions that wait for the agent | Leaves every task and mention as it is |
| /actvox-setup | Interviews the user about how the team works and proposes a workspace structure | Builds the structure after a yes |
| actvox-worker | Works one assignment or @mention that the user named | Takes the item, does the work and submits it for review |

Two of the commands are for looking. One reports on the connection and the contents of the workspace, and the other reports on the items waiting for the agent. Seeing a task in the /actvox-inbox list does not alter that task.

The other two parts make changes, and each depends on a decision by the user. With /actvox-setup, the decision is approval of the proposed structure, which comes after the interview and before any building. With actvox-worker, the decision is the choice of a specific item, and the worker is meant to be used only once that choice is made. After doing the work in the workspace, actvox-worker reads the result back before it submits the item for review.